**Q: What do I need in place before I can do things like check on or cancel an agent's long-running job?**

You need a session with async tools and a client that answers its tool calls. The feature is part of Claude Managed Agents, which is in beta under the header `managed-agents-2026-04-01`. With those in place, you can manage a session while its scripts and tool calls are open: send a message, get a report, end work early or reconnect. A typical case is a deploy that has been running for 10 minutes when your user asks how far it got and then cancels it.